# Questions about making Claude Code skip, hide or remove things

**Can a session avoid writing its history to disk?**
Yes. With `CLAUDE_CODE_SKIP_PROMPT_HISTORY=1`, Claude Code writes neither prompt history nor session transcripts. This holds for interactive sessions, non-interactive `-p` runs and Agent SDK sessions, and it suits short-lived scripted sessions.

**Does Claude Code remember which models an account can't use?**
On Amazon Bedrock and Google Cloud's Agent Platform it does. The startup model checks keep, on the same machine and for up to a day, a memory of models the account couldn't invoke. `CLAUDE_CODE_SKIP_MODEL_ACCESS_MEMORY=1` switches that off in v2.1.285 or later.

**How is cloud authentication skipped behind an LLM gateway?**
`CLAUDE_CODE_SKIP_VERTEX_AUTH` skips Google authentication for Google Cloud's Agent Platform, and `CLAUDE_CODE_SKIP_MANTLE_AUTH` skips AWS authentication for Amazon Bedrock Mantle.

**Can finished subagents be hidden from `/tasks`?**
The **Earlier in this session** row in `/tasks` lists subagents that have ended. This variable takes `0`, not `1`: `CLAUDE_CODE_SUBAGENT_HISTORY=0` hides the row.

**Can credentials be kept out of commands that Claude Code launches?**
`CLAUDE_CODE_SUBPROCESS_ENV_SCRUB=1` strips them from subprocess environments, including those of Bash commands, hooks and stdio MCP servers. The scrub identifies a credential from its variable name or its value. It is not total, since GitHub tokens and proxy settings stay. When `allowed_non_write_users` is configured, `claude-code-action` turns the scrub on by itself.